**Worked Example: Investigating an Application Error with the Sentry Connector for Claude**

Suppose a developer wants to know why an application is failing, and has added the Sentry connector using "Add to Claude" on its listing in the Claude marketplace on claude.com. That listing presents the connector as a way to "search, query, and debug errors intelligently," with Sentry context available so that debugging goes faster. The steps below are an illustration that matches each need to a listed tool by its name.

First, the developer needs to locate the problem. The listing says that the connector can query for project information and access Sentry Issue and Error details. The matching lookup tools are `find_projects`, `find_issues` and `find_errors`, followed by `get_issue_details` for a closer look at an issue and `get_event_attachment` for an event's attachment.

Second, the developer wants a cause. The listing states that the connector can trigger a Seer Issue Fix run to generate root cause analysis and that it can retrieve solutions. The tool for analyzing an issue with Seer is `analyze_issue_with_seer`.

Third, a documentation question may come up along the way. The connector has two tools for that purpose: `search_docs` and `get_doc`.

One capability in the listing's description goes unused in this walkthrough. The connector can also create projects, which a developer would need only if the work called for a new one.